A developer on a small team spends most days writing smart contracts and works with a coding agent beside her. She wants to know whether someone has already packaged know-how for her contract language, so that the agent can draw on it.

Solidity Workbench is one answer. It is a plugin listed in the Claude marketplace, at claude.com/marketplace/plugins/solidity-workbench, and its listing describes it as "Solidity skills for coding agents." That matches her case, since Solidity is the language her contracts are written in and the skills are meant for coding agents.

To get it, she opens the listing page and uses the "Add to Claude" link, which opens in a new tab. Under "What's included", the page shows a skill named `storage-optimizer`, which the listing says reduces the storage a Solidity contract pays for.